While reading logs from her grant-tracking agent, Leila notices that at one point the model produced a block of text between `<summary>` and `</summary>`. She assumes the library must be extracting whatever sits inside those markers and worries about how that extraction might break.

No such extraction happens. Her agent uses SDK-based context compaction, the `compaction_control` parameter of the Anthropic Python SDK, which shrinks the history once token usage exceeds a threshold. At that moment a summary prompt is injected as a user turn, and the model writes its summary wrapped in `<summary></summary>` tags. The Claude Cookbook recipe published November 24, 2025 states that these tags aren't parsed; they are there to help guide the model. Afterward the history is cleared and the task resumes with only the summary. The recipe requires Anthropic SDK 0.74.1 or later.